**Which permission mode guarantees Claude never stops to ask me something while I'm away from my SSH session?**

None of them does: Claude can stop to ask you something in every permission mode. What you can do is make it ask less often. In a Claude Desktop SSH session, which runs Claude Code on a remote machine, allow more steps up front by choosing Auto mode or by adding allow rules to `~/.claude/settings.json`. Edit the copy of that file on the remote machine, since Desktop doesn't copy the settings in your own computer's `~/.claude/settings.json` over. You can also combine this with the `permissions.denyInsteadOfPrompting` setting, which denies steps that need approval and requires Claude Code v2.1.319 or later on the remote machine.